The launcher version cards in Claude Desktop on 3P, such as `Your organization's launcher started a different Claude Code version` and `Your organization's launcher didn't start Claude Code`, don't clear on a retry. They appear when the corporate launcher, an organization's program for starting Claude Code, runs a version that Claude Desktop doesn't accept. Sending another message in the Code session brings the same card again. The cause lies in the version that the launcher runs, which should be the Claude Code engine at the path Claude Desktop passes.